One catch-all branch can cover every JSON type that a visitor in the Anthropic Java SDK doesn't handle explicitly, but the developer has to write it. Suppose an undocumented Claude API response property is usually null or a number, so the `JsonValue.Visitor` passed to `JsonValue.accept(...)` overrides only `visitNull()` and `visitNumber(Number value)`. The skipped methods, such as `visitString` and `visitObject`, still have default implementations, and each forwards to a shared method whose own default is to throw. That method is `visitDefault`, and it can be overridden.